Two installs run side by side while a beta MCP tunnel in Claude Enterprise is being replaced, so they need separate names and directories. The old install keeps its own name, which defaults to `mcp-tunnel`, and removal commands must target that name. The new one, taken through the Helm or Docker Compose setup up to and including the test tool call, is called `mcp-tunnel-3`. Naming it in a removal command, or running the command from its directory, would act on the new install instead of the old.